**Q: What happens, in order, after I run `/competitive-brief`?**

The competitive-brief skill in Anthropic's product-management plugin (GitHub repository anthropics/knowledge-work-plugins) lays out four steps for Claude. Step one is "Scope the Analysis", in which Claude asks you about the competitors, the focus and the decision at stake. Step two, "Research", draws on web search and on any connected knowledge base or chat tool. In step three, "Generate the Brief", Claude writes the competitive analysis itself. The last step is "Follow Up", where Claude asks whether you want more depth on any part and offers related materials such as an executive summary or sales battle cards.